The founder of a Claude-powered board-game rules explainer opens the tuning folder and finds scores labelled `clarity` and `pass`. She cannot tell what either measures, and she wants a plain account of progress without reading transcripts.

Two prose files in the working directory of the eval hill-climbing loop for Claude apps (`/claude-api hillclimb`) cover those needs. `metrics.md` is a free-text rubric in markdown that says what each metric means, and the full viewer renders it. `narrative.md` is an executive summary written by the model. It is rewritten after every round, so it reflects the loop's current position, and it receives a final version when the loop ends.

Both files sit at the top of the directory, by default `.claude/hillclimb/<flow>/`, next to `_state.json`. Their names must stay exactly as written, since the report generator reads the tree directly.